When a turn runs somewhere other than on Claude Fable 5.2 or Claude Mythos 5.2, expect it to proceed without the thinking blocks those two models wrote. The Claude API drops that reasoning whether the other model was picked on purpose or took the turn as a retry on one of Claude Fable 5.2's permitted fallback targets. One other model escapes the drop, and that model is Claude Opus 5.6.